`@anthropic-ai/aws-sdk` and `Anthropic.Aws` are dedicated packages that supply the Claude Platform on AWS client, the first for TypeScript and the second for C#. They are installed with `npm install @anthropic-ai/aws-sdk` and `dotnet add package Anthropic.Aws` respectively. Each provides a client class that is created with `new`.

```typescript
import AnthropicAws from "@anthropic-ai/aws-sdk";
const client = new AnthropicAws();
```

```csharp
var client = new AnthropicAwsClient();
```